Claude Academy's mapping of owners to the five Claude Enterprise rollout decisions (Structure & Identity, Access, Governance, Spend and Visibility) is a guide to who should be involved, and it is not a rule. It lists characteristics to look for, such as being able to commit budget or answering for data risk. If a decision has no obvious owner, the administrator should take those characteristics to whoever runs the nearest function and ask who should grow into the responsibility.